Hannah archived an old Claude Managed Agents deployment for her veterinary clinic's reminder work, yet her Terraform report still shows it as active. She suspects the archive failed.

It did not necessarily fail. In the `anthropic_beta_deployments` data source of the Anthropic Terraform provider, a deployment's computed `status` is only ever `active` or `paused`. An archived deployment reports `active` with `archived_at` set to the time it was archived; `archived_at` is null for a deployment that is not archived. To find archived ones, Hannah checks that field:

```hcl
data "anthropic_beta_deployments" "all" {
  include_archived = true
}

output "archived_ids" {
  value = [for d in data.anthropic_beta_deployments.all.items : d.id if d.archived_at != null]
}
```

For paused deployments, `paused_reason` explains why the deployment is paused. It is non-null exactly when `status` is `paused` and null otherwise.